`CLAUDE_CODE_DISABLE_FILE_MENTIONS` is an environment variable added in Claude Code 2.1.299. It changes how `@` file mentions, the references to files written in a prompt, are delivered to Claude. With the variable in effect, Claude does not receive the contents of the mentioned files. It receives their paths instead and can read the files with its file tools.